**`query_source` values for Claude Code background checks**

Three `query_source` values identify background checks in Claude Code's OpenTelemetry events: `"model_validation"`, `"quota_check"`, and `"verify_api_key"`. They correspond to model validation, quota, and API key checks, which Claude Code logs as `api_request` events from v2.1.349. Filter out events with any of these values to keep those checks from being included in a count of requests or of active users.